Every Monday a team lead at a help desk assembles a summary for her director, and she would like a dashboard to fetch the agent data from Zoom for her. She asks an analyst which reporting calls are available.

The analyst finds two endpoints under the Reports tag of the Zoom Workforce Management API, listed in the Zoom plugin's reference in Anthropic's knowledge-work-plugins repository:

```
GET /workforce-management/reports/adherence/agents
GET /workforce-management/reports/schedules/agents
```

The first lists agents' adherence data, and its operation ID, the identifier for the call in Zoom's API description, is `listAdherenceAgents`. The second lists all schedule agents and has the operation ID `listScheduleAgents`. Neither path contains a placeholder, so the analyst appends each one as written to the base URL `https://api.zoom.us/v2`.